**Q: Who grants access to self-hosted Claude Managed Agents? I'm signed in to the Claude Console and belong to two organizations.**

It depends on whether either organization already has access. If one does, sign in to the Claude Console at platform.claude.com and switch to that organization. With two memberships, check which organization is currently selected, because being signed in under the other one isn't enough. After switching, reload the self-hosted documentation page that you were trying to read.

If neither organization has access to self-hosted Claude Managed Agents yet, contact your Anthropic account team to request it.